The Planday integration for Claude, which is in early access, connects through the user's standard Planday login. Its listing in the Claude marketplace describes this connection as secure and says that zero configuration is required. The wording there is: "Securely connect via your standard Planday login with zero configuration required."